**Q: What fields go into the config of an Email Agent Demo action template?**

A template in Anthropic's Email Agent Demo imports `ActionTemplate`, `ActionContext` and `ActionResult` from `"../types"` and exports `config: ActionTemplate`. Its fields are `id` (kebab-case and user-specific), `name` (for UI display), `description`, an optional emoji `icon`, and `parameterSchema`. The schema is an object whose properties each have a type (string, number or boolean), a description, and optional `enum` and `default`. A `required` list names the mandatory parameters.

```typescript
import type { ActionTemplate, ActionContext, ActionResult } from "../types";

export const config: ActionTemplate = {
  id: "unique_action_id",
  name: "Human Readable Name",
  description: "What this action does",
  icon: "📨",
  parameterSchema: {
    type: "object",
    properties: {
      paramName: {
        type: "string",
        description: "Parameter description",
        enum: ["option1", "option2"],
        default: "defaultValue"
      }
    },
    required: ["paramName"]
  }
};
```